**If my after-the-tool hook fails with blocking on, does that hide the tool's output from Claude?**

It doesn't. A `PostToolUse` hook in the Claude Agent SDK runs after a tool call succeeds, so the tool has already run by the time your callback fails. With `onFailure: "block"` set on the matcher (`on_failure="block"` in Python), Claude receives the failure as feedback and still reads the tool's original output.

A timeout is quieter: after a `PostToolUse` callback exceeds its timeout, Claude reads the original output with no failure feedback at all.

To stop a call when a check fails, put the check on `PreToolUse`, which runs before the tool. The block option needs TypeScript Agent SDK v0.3.317 or later, or Python Agent SDK v0.2.177 or later.